**Who decides when Anthropic's permissions on our old bucket can go?**

*My listing has shown no new objects for a while. I figured that's my call now, since it's our cloud account.*

Wait for your Anthropic account team. With Enterprise Frontier Safeguards (EFS, in beta), the end of writes to a customer-owned bucket isn't the end of Anthropic's work there: it still needs access to read what's stored and to delete what has expired.

Start by stopping any pipeline that applies the Terraform setup file, because a `terraform apply` creates Anthropic's grants again. Then talk to the account team and hold off until they answer. Their confirmation that Anthropic has stopped using the bucket is the signal to remove Anthropic's grants, and only those grants.